**Q: Some of my Claude calls take forever and burn way more tokens than I expect. How do I see where it all goes?**

Trace them with OpenTelemetry (OTel). An OTel span is a timed step with attributes, and spans show where a request's time and tokens went. For Claude they have two origins. The Claude SDK creates spans inside your own process, one for every request it sends. The Claude API creates spans on Anthropic's side for the work done within each request and sends them directly to your observability backend.

Be careful about building on exact names. As of the Claude Cookbook tracing notebook published October 13, 2026, both halves are in beta, so span names and attributes can change from one version to the next.